**Q: Status says `Ended`. What's the call to actually get Claude's output from a Message Batch in Rust?**

Call `results` on the batches handle with the batch ID, then pull lines from the returned value until it runs out:

```rust
let batches = client.messages().batches();
let mut results = batches.results(&batch.id).await?;
while let Some(line) = results.try_next().await? {
    let id = line.custom_id;
    // match on line.result here
}
```

The Anthropic Rust SDK delivers the results one line at a time. Every `try_next().await?` yields `Some(line)` while lines remain, and the loop finishes when they are exhausted. A line has two fields to read: `custom_id`, the identifier that you gave the request, and `result`, a `MessageBatchResult` describing its outcome. Lines arrive in any order, so use `custom_id` to identify each one.